The provider block's `workspace_id` must name a workspace that already exists by the time you run `terraform plan` with the Anthropic Terraform provider on Claude Platform on AWS or Claude Models on Google Cloud (Anthropic managed). On these platforms it stands in for `organization_id` and names the workspace that the provider acts in. It isn't an access control: the cloud's IAM determines what the cloud credentials can reach.